Claude's access to Health Connect on Android is read-only. Claude can read health data from Health Connect, Android's centralized platform for health and fitness data, but it cannot write or modify entries there. This access belongs to Claude's health features, which are in beta on Pro, Max and Ultra plans only, require Android 14 or later, and are currently limited to users in the US.